# Choosing how to control Claude's output format

A developer building on the Claude API has several ways to make responses arrive in a predictable shape. The right one depends on what shape is needed and which model is being called.

**Is the output JSON that must follow a schema?** Use structured outputs, the Claude Platform feature intended for schema-following JSON. It is the recommended route for that job, ahead of describing the format in a prompt or prefilling the reply.

**Does the output need more flexibility than a schema allows?** In that case prompting is the better tool. Four prompting techniques make Claude's outputs more consistent:

1. Specifying the exact format.
2. Prefilling the response.
3. Constraining the output with examples.
4. Grounding answers in retrieval.

**Is prefilling an option on the chosen model?** Prefilling means that the developer writes the first part of the `Assistant` turn, and Claude carries on from there. Claude 4.6 and later models do not support it, and neither does Claude Mythos Preview. An application on one of those models has two replacements: structured outputs, where the model supports that feature, or format instructions placed in the system prompt.

| Need | Choice |
|---|---|
| JSON matching a schema | Structured outputs |
| A format more flexible than a schema allows | Prompting techniques |
| Format control on Claude 4.6 and later models or Claude Mythos Preview | Structured outputs if supported, or system prompt instructions; no prefill |

A service that returns schema-bound JSON records falls in the first row. A report whose layout needs more freedom than a schema gives falls in the second.